**Do I move our internal Git hostname into `git.private_hostnames`, or list it twice? And do I include the port?** We run self-hosted Claude Managed Agents, the name resolves to a private address, and my team manages its DNS.

List it in both places. The hostname stays in `git.allowed_hostnames`, the list of Git hosts that sessions may use, and you also add it to `git.private_hostnames`. Write the `git.private_hostnames` entry without a port. That setting fits your case because two conditions hold: the name resolves to a private address, and you control its DNS records. If someone else controlled those records, you would use the host's IP address in `git.allowed_hostnames` and in repository URLs instead. Apply the settings change when you're done.